**Q: I read that companies using Attention all get 40% higher win rates. True?**

Not all of them. The figure in Anthropic's case study is "up to 40%", so it is the top of the range, and it was reported by Attention's customers. Attention is a sales platform whose AI agents use Claude to produce coaching scores, CRM data and follow-up emails.

The case study attributes the gain to sales teams trusting those Claude-generated outputs enough to act on them in live deals. When a coaching score is reliable, managers use it, reps improve and win rates go up. When a follow-up email is well-calibrated, reps send it and deals progress. By the case study's account, the results depend on the reasoning layer being good enough to earn that trust.